Linked billing relies on a standard OAuth pattern, the authorization code flow with PKCE, to link a customer's Claude organization to a developer's app. After approval, `auth.claude.com` redirects the customer's browser with a one-time code, and the browser passes the code to the product's back end. The browser doesn't redeem it. The back end performs the code exchange with `auth.claude.com` and receives the connection ID and OAuth tokens. Linked billing is part of Claude Platform OAuth, which is in beta.